**The built-in browser in Claude Cowork**

On August 26, 2026, Anthropic announced that Claude Cowork on the Claude desktop app now includes a browser of its own. When a task calls for a website, this built-in browser opens in the side panel, and Claude works inside it: moving between webpages, reading their contents, clicking, and typing.

Before that announcement, web access in Cowork had one route. A user who wanted Claude to use the web had to give it access to the user's own browser by way of the Claude in Chrome extension. Anthropic's case for adding a second route was that "a lot of web tasks don't need your browser, just a browser."

The feature lets a user hand off the web portion of a task and stay where they are. Anthropic's examples include completing a form, pulling figures from a dashboard, and working through a portal for which no connector exists. No extension has to be installed and no setup is required.

Separation from the user's own browser defines the design. Anthropic summarizes it as "It's Claude's browser, not yours," and says that with the built-in browser Claude never sees the user's tabs, bookmarks, or passwords. Anything from the user's own browser is shared only if the user chooses to share it.